The owner of an online stationery shop keeps hearing from bloggers and hobbyists who say they already recommend her notebooks. She would like to reward them when their recommendations turn into orders, and she wants a way for newcomers to ask to join.

An affiliate program is the arrangement she is describing, and Hermoso Creators & Affiliates, a Claude marketplace plugin, covers it. The plugin's listing says Hermoso affiliate programs pay commission on sales. Anyone can apply on a public page, so the bloggers don't need a personal invitation. Approval comes next: each approved affiliate receives a code and a tracked link. This differs from Hermoso's creator campaigns, which pay for posts about a brand, whereas the affiliate program pays when sales happen.